To supply a Zoom OAuth app's client identity and client secret, a developer goes to Zoom Marketplace -> OAuth app -> App Credentials, where both values are found. According to the OAuth environment variables reference in the Zoom plugin for Claude (in the `anthropics/knowledge-work-plugins` GitHub repository), neither value is optional. The identity belongs in the `.env` key `ZOOM_CLIENT_ID`, while the secret belongs in `ZOOM_CLIENT_SECRET`.